**Q: A long command has Claude sitting idle in the VS Code chat panel. I assume my only choice is to wait it out or cancel?**

There's a third option. When a command or a subagent is keeping Claude waiting in the Claude Code VS Code extension, look below its entry in the chat panel and click **Run in background**. Claude then carries on with its turn instead of waiting, and it's notified once the backgrounded work finishes.

If you want to look in on that work afterward, type `/tasks` in the prompt box. This opens the agent map, which lists the session's subagents and background tasks and lets you read their activity or stop them.